Zoom's OBF (On-Behalf-Of) token depends on the presence of the user who authorized it. That user must be in the meeting, and a Meeting SDK bot that joined with the token is immediately disconnected if the user leaves. The ZAK (Zoom Access Key) token behaves differently on both points: no user presence is needed, and the bot stays connected when the token's owner leaves. This comparison comes from the bot-authentication reference in the partner-built Zoom plugin (anthropics/knowledge-work-plugins).